**I've filled in my Zoom credentials, but two env vars are still blank: the redirect URI and the session secret. What goes in those?**

For `ZOOM_APP_REDIRECT_URI`, take your app server's URL and add `/auth` to the end. For `SESSION_SECRET`, supply a random string, which the app uses for cookie signing. Both definitions come from the in-meeting apps guide in the partner-built Zoom plugin (GitHub repository anthropics/knowledge-work-plugins). The guide attributes only the other two variables, `ZOOM_APP_CLIENT_ID` and `ZOOM_APP_CLIENT_SECRET`, to the Marketplace App Credentials. The redirect URI depends on where your server runs, and the session secret is a value you provide.